Three to five key terms, taught in advance, defined in student-friendly language and kept available while students read and write, form one approved support for below-level learners. A second breaks the reading into chunks with annotation cues, such as circling the main idea, underlining one piece of evidence and marking an unknown word with "?". A third is a graphic organizer chosen to match the literacy task. All three appear among the acceptable scaffolds under rule R4 in the English language arts reference of Anthropic's `k12-lesson-differentiation` skill.